Troubleshooting work that had taken 3-5 days was finished in under an hour once customer success managers, or CSMs, applied Claude directly to customer escalation workflows. That result was reported by HubSpot, the customer platform company, in its Claude case study. It comes with a caveat: the metric is based on HubSpot's internal analysis through 2025, is meant only as an illustration, and will vary by configuration, usage and context.